Olu volunteers at a makerspace that has its own Linux box already running containers. He wants to put the Agent Battle event server from anthropics/cwc-workshops on that machine instead of signing up with a cloud provider.

Hosting option C covers any Docker host. He sets the two keys and brings the server up in the background:

```bash
WORKSHOP_KEY=devkey ADMIN_KEY=$(openssl rand -hex 16) docker compose up -d
```

`WORKSHOP_KEY` is the secret shared with participants' bots, shown here with the value `devkey`, and `ADMIN_KEY` is the private key for the admin panel.

Two steps remain. He fronts the server with anything that terminates HTTPS, such as Caddy, an ALB or a cloudflared *named* tunnel. He also sets `PUBLIC_URL` to the server's public base URL, which the join panel and share block use.